A freelancer building a customer-feedback sorter has the address of Linear's hosted tool server and needs to know what else the agent definition requires to point at it.

In Claude Managed Agents, such a service is an MCP (Model Context Protocol) server, declared in the agent's `mcp_servers` array. Each entry has three fields, and all of them are required:

- `type` is `"url"`.
- `name` is a unique name, which `mcp_toolset.mcp_server_name` refers to.
- `url` is the MCP server's endpoint URL, using Streamable HTTP transport.

```json
{
  "mcp_servers": [
    { "type": "url", "name": "linear", "url": "https://mcp.linear.app/mcp" }
  ]
}
```

Since the name must be unique, a second server needs a different one. The entry has no auth field. Credentials live in a vault, Anthropic's managed credential store, attached with `vault_ids` on session create. Access to the server's tools is granted by an `mcp_toolset` entry in `tools`.